**Recipe: ask a Managed Agents agent about a spreadsheet export, using PHP**

*You need:* PHP SDK 1.0.0 or later, an existing `$agent` and `$environment` for Claude Managed Agents (beta), and a local `data.csv`.

*Step 1: upload.* Wrap an open file handle with `FileParam` from `Anthropic\Core` and call `$client->files->upload`. The returned object holds the file ID in `$file->id`.

```php
use Anthropic\Core\FileParam;

$file = $client->files->upload(
    file: FileParam::fromResource(fopen('data.csv', 'r'), contentType: 'text/csv'),
);
```

*Step 2: mount.* Session creation happens on a different branch of the client, `$client->beta->sessions`. A mount is an entry in `resources` that joins the file ID to a path, built with a class from the `Anthropic\Beta\Sessions` namespace.

```php
use Anthropic\Beta\Sessions\BetaManagedAgentsFileResourceParams;

$session = $client->beta->sessions->create(
    agent: $agent->id,
    environmentID: $environment->id,
    asyncTools: ['type' => 'enabled'],
    resources: [
        BetaManagedAgentsFileResourceParams::with(fileID: $file->id, mountPath: '/data.csv'),
    ],
);
```

*Step 3: ask.* Open the event stream with a streaming Guzzle transporter before sending, since a stream delivers only events that occur after it opens.

```php
$streamingClient = new GuzzleHttp\Client(['stream' => true]);
$stream = $client->beta->sessions->events->streamStream(
    $session->id,
    requestOptions: ['transporter' => $streamingClient],
);
$client->beta->sessions->events->send(
    $session->id,
    events: [
        [
            'type' => 'user.message',
            'content' => [['type' => 'text', 'text' => 'List the columns in /data.csv']],
        ],
    ],
);
```

*Step 4: print the reply.* Inside `foreach ($stream as $event)`, an `agent.message` event holds an array of content blocks in `$event->content`. Print `$block->text` only for blocks whose type is `text`:

```php
if ($event->type === 'agent.message') {
    array_walk(
        $event->content,
        static fn($block) => $block->type === 'text' ? print($block->text) : null,
    );
}
```

The same loop answers any call paused with permission `ask`, and it breaks on `session.status_idle` unless the stop reason is `requires_action`. Call `$stream->close()` afterwards.